**Worked Example: Modeling a Plant's Pumps with the Timebase Atlas Plugin**

Suppose an engineer wants to represent a plant's pumps in Timebase Atlas, which its Claude marketplace listing describes as a knowledge graph that turns plant tags, rows and topics into a model that people and agents can reason over. Four components of the Timebase Atlas plugin cover different parts of this job.

*Defining the ontology.* A domain's ontology is its set of entity types, properties, data types and relationships. The build-domain component designs and builds one end to end. It interviews the engineer, plans those elements and gets approval, and only then writes them with the Atlas MCP tools.

*Adding the individual pumps.* An entity type describes a kind of thing, and an instance is one particular thing. The map-instances component populates the domain with instances such as equipment, sites and tags, along with the relationships between them. It does this by authoring instance maps, which are `.map.json` definitions.

*Linking to historian tags.* If the pumps have tags in Timebase Historian, bind-historian-tags binds Atlas properties to those tags. It finds the tags, matches them to instances and properties, works out the binding paths for a whole series, and checks the property ranges and pins.

*Deriving a value.* When the engineer wants a property that is computed, calculate-properties adds it. The component writes a function, meaning a typed signature with a C# body, wires the function to the property with a Calculated strategy in an instance map, and compiles.